A 200K-token context window and a 64K-token cap on output describe one Active model among the current recommended Claude models: Claude Haiku 4.5. Code that contains the dated string `claude-haiku-4-5-20251001` is using this model's full ID. The shorter form, `claude-haiku-4-5`, is its alias, and Anthropic recommends aliases for the Claude API wherever they are available.